**Sharing one folder, not the whole disk**

Aisha, a teacher who codes on weekends, wrote a small Model Context Protocol (MCP) server to expose her lesson-plan folder to an AI assistant. It joins whatever path is requested onto the folder's location and opens the file. A friend tries a path with several `../` segments and reads a file from elsewhere on her laptop.

This is a directory traversal attack: a crafted path climbs out of the intended directory. Aisha's server offers its files as MCP resources with `file://` addresses, and the 2026-07-28 revision of the MCP specification set a firm rule for that case. Servers MUST sanitize file paths to prevent directory traversal attacks when serving `file://` resources.

The duty falls on the server. Aisha changes hers to resolve each requested path fully and refuse anything that ends up outside the lesson-plan folder.